A museum's technician has been asked for a Linux desktop program where visitors can see and talk to a remote guide. He knows the Zoom Video SDK for Linux can run bots without a screen, but this job needs windows, buttons and visible video.

For applications that require a graphical user interface, the Zoom plugin's video-sdk/linux skill points to two quickstart templates. The Qt one is at https://github.com/tanchunsiong/videosdk-linux-qt-quickstart, and the skill marks it as recommended. The GTK one is at https://github.com/tanchunsiong/videosdk-linux-gtk-quickstart.

The skill suggests Qt for cross-platform apps, modern C++ features and better tooling. It suggests GTK for a native Linux look, a lightweight program and GNOME integration. Without a particular need for what GTK offers, the technician would begin with the recommended Qt template.